**`claude_code_security_scan_project_updated`**

`claude_code_security_scan_project_updated` is an activity type in the Compliance API feed returned by `GET /v1/compliance/activities`. It covers two groups of events on a Claude Code Security scan project. In the first group, the project was archived, unarchived, created, or migrated to a new product experience. In the second group, a user paused the project's scheduled scanning, unpaused it, lifted a billing pause on the project, or changed the project's settings.

```
GET /v1/compliance/activities?activity_types[]=claude_code_security_scan_project_updated
```